**So CLAUDE.md is basically a notes file I write once and paste into Claude Code whenever I need it, right?**

Both halves of that are mistaken. CLAUDE.md files are special files that Claude automatically pulls into context when starting a new conversation in Claude Code, so no pasting is needed. They are also meant to be revised. Anthropic's guide "Scaling agentic coding across your organization" recommends that pilot users document their coding standards, gotchas and best practices in CLAUDE.md files, and then take time to iterate on them as they would on any other agentic prompt. The guide's reminder on that point is "The devil is in the details!"